Three weeks before a developer summit, the program chair has two worries. He cannot tell which talks are drawing the most people, and he suspects that one panelist has been booked in two places at once.

Both questions fall within what the RainFocus connector for Claude lists. It lets Claude check session attendance and interest data to spot demand patterns across sessions, which speaks to the first worry. It also lets Claude identify scheduling conflicts across speakers or sessions, which covers the panelist. The chair can ask Claude to compare interest across his sessions and then to look for speaker conflicts. Claude works from the event's RainFocus data, reached through MCP Profiles, the OAuth-secured AI agent connectivity layer within RainFocus Nexus. A configured MCP Profile and Integration Suite access are required.